# Troubleshooting 400 errors from Claude through the OpenAI SDK

**Symptom:** A Chat Completions request sent with an OpenAI SDK to `https://api.anthropic.com/v1/`, Anthropic's OpenAI SDK compatibility layer, comes back with a 400 error. Check the request for these causes.

**`temperature` is below 1.** Claude 4.7 and later models and Claude Mythos Preview reject any such value, so remove the field. The layer's range is 0 to 1 inclusive, and a number above 1 is capped at 1.

**`top_p` is not `0.99`.** The layer passes `top_p` to the model. Claude 4.7 and later models and Claude Mythos Preview accept only the default, `0.99`. Omit the field there.

**Both sampling fields are present.** Setting `temperature` and `top_p` in the same request also triggers a 400 error.

**`tool_choice` forces a call.** Some models refuse `"required"` or a named function. Switch to `"auto"` on those models.

**`response_format` has the wrong value.** The only accepted form is `json_schema` with `strict: true`, and the schema is subject to the JSON Schema limitations of structured outputs. Values such as `json_object` and `text` fail. While editing, move any text from `response_format.json_schema.description`, which is ignored, to a `description` within `schema`.

**`thinking` is `{"type": "adaptive"}`.** The layer rejects this value. Where a model refuses `enabled` in the native Claude API, the layer itself converts `enabled` to adaptive thinking; `budget_tokens` remains mandatory in that case and has no effect.

**A user message contains audio or a file.** Content parts typed `input_audio` or `file` are rejected. Strings, `text` parts and `image_url` parts with a `url` are supported, and an image `detail` or a user `name` is merely ignored.